Sofia maintains a provisioning script for developer machines. It refreshes and removes Claude Code plugin catalogs, then searches the printed sentences for the word "Successfully", which she finds brittle.

The `--json` flag gives her something structured to parse. On both `claude plugin marketplace remove` and `claude plugin marketplace update`, it prints whether the command succeeded, along with its message, as one JSON object on the last line of stdout. The flag requires Claude Code v2.1.287 or later.

```bash
claude plugin marketplace update your-marketplace --json
claude plugin marketplace remove your-marketplace --json
```

One restriction affects her loop. Without a marketplace name, `claude plugin marketplace update` refuses `--json` and exits `1`. To get JSON results for all her marketplaces, she calls `update` once per name and reads the final stdout line each time.